Skill sharing with groups is a beta feature of Claude Enterprise that Anthropic announced in the Claude changelog on August 13, 2026. It lets an organization share a skill with a whole group at once. The feature has two prerequisites, both handled by an admin: group sharing for skills must be turned on, and sharing with the particular group must be allowed.